**`claude_desktop_organization_required`**

`claude_desktop_organization_required` (`ClaudeDesktopOrganizationRequired`) is a Compliance API settings update for the organization setting "Require this organization in Claude Desktop". The setting decides whether members who also belong to another organization must switch to this one in Claude Desktop. Both `current_value` and `previous_value` are optional booleans or null. A null `current_value` means the setting is no longer set for the organization, so it is off.